An IT lead at a game studio, Mei, is handing a contractor the task of removing one team's Claude Code configuration through a script. The contractor asks which kind of key to request, since the studio has several.

For the Delete RBAC Group Claude Code Managed Settings endpoint, `DELETE /v1/organizations/claude_code/managed_settings/rbac_groups/{rbac_group_id}`, the accepted credential is an Admin API key at the organization level, and that key must carry the scope `write:claude_code_managed_settings`. Mei should check both properties before passing a key along. The script sends it as a bearer token:

```bash
-H "Authorization: Bearer $ANTHROPIC_API_KEY"
```

This endpoint belongs to the Claude Code Managed Settings API, a beta open only to Claude Enterprise organizations, and each request also needs `anthropic-beta: ce-claude-code-managed-settings-2026-10-06`.